Starting work in Claude Managed Agents can take two requests, one to create the session and another to send the agent its first event. When the opening instruction is already known, a single request does both. The events travel with the create call and are handled in the order listed. The optional parameter that carries them is `initial_events`, shown here as a Python argument to the beta method `client.beta.sessions.create()`:

```python
initial_events=[
    {"type": "user.message", "content": [{"type": "text", "text": "Review the auth module."}]},
],
```